Oluwaseun manages a platform team whose engineers take turns watching a Slack channel for broken builds and failed deployments. He wonders whether an AI teammate could take the first look, and he wants evidence that someone relies on one for real work.

Claude Tag, Claude working in a team's Slack channels, has such a case: Anthropic runs Claude Tag in production as its first responder for CI/CD failures, meaning failures in automated build and deployment pipelines. The post "Claude Tag in production at Anthropic" at `claude.com/blog/ai-ci-cd-on-call` describes how.

To try Claude Tag himself, Oluwaseun needs a Team or Enterprise plan and an Owner to run setup at `claude.ai/admin-settings/claude-tag`. After connecting GitHub and granting a repository, he can confirm access from Slack:

```text
@Claude list the open pull requests in your-org/your-repo and who each one is waiting on
```